A release manager at a fintech company is about to disconnect an old GitHub organization from the company's Claude organization. Teams still merge code there, and he wants to know what will break first.

Unlinking an account on the Git providers page (Team and Enterprise plans) has three results worth checking:

- Features such as Code Review stop working on that account's repositories for the Claude organization.
- Scheduled tasks that a Claude agent identity runs on those repositories turn off.
- Cloud scheduled tasks that members set up for themselves stay on.

One step must come before the unlink. If the organization runs Claude Approvals on those repositories, Approvals should be turned off there first. Otherwise a required check can block merges. He therefore has Approvals switched off on those repositories, and an Owner, the role needed to end links, unlinks afterward.